**REST routes for managing Anthropic organization webhooks? I guessed PATCH for updates.**

Updates use `POST`. Organization webhooks are a Claude API beta managed through the Admin API, with the `anthropic-beta: webhooks-2026-10-07` header:

```
GET    /v1/organizations/webhooks                        list
POST   /v1/organizations/webhooks                        create
GET    /v1/organizations/webhooks/{webhook_endpoint_id}  get one
POST   /v1/organizations/webhooks/{webhook_endpoint_id}  update
DELETE /v1/organizations/webhooks/{webhook_endpoint_id}  delete
```

So a `POST` to the collection path creates an endpoint, while a `POST` to a path with an endpoint ID modifies that endpoint. An update can change five fields: `url`, `name`, `description`, `enabled_events` (the event types it receives), and `state` (`enabled` or `disabled`). An Admin API key can make all of these requests.